To build one reading list, a public library's Claude agent asks for the patron's branch, fetches catalog results ten at a time, and calls the model again just to sort them by year. The loop runs to many model calls per request.

Four agent-loop levers on the Claude API suit this shape. The application can prefetch what it already knows, such as the patron's branch. The search tool can return more per call. Mechanical steps like sorting can move into code. Programmatic tool calling is the fourth option.

Two of these carry trade-offs. Bigger result pages add input tokens, so the page size is worth timing on the library's own tasks. A prefetch can delay the first visible output, which matters because patrons watch the list appear. Each change is tried alone against the current setup, on the eval, before the helpful ones are combined.